On a sailing-charter booking site, a developer has written a Java class named `GetWeather` for forecasts and now wants Claude to know that it can ask for one. The Anthropic Java SDK registers such a class as a tool, a function Claude may request, with `MessageCreateParams.Builder.addTool(Class<T>)`. The import matters: this method belongs to the builder of the beta `MessageCreateParams`, in `com.anthropic.models.beta.messages`. The request therefore goes through `client.beta().messages().create(...)`, and the reply is a `BetaMessage`.

```java
import com.anthropic.models.beta.messages.*;
import com.anthropic.models.messages.Model;

MessageCreateParams.Builder createParamsBuilder = MessageCreateParams.builder()
    .model(Model.CLAUDE_OPUS_5_6)
    .maxTokens(2048)
    .addTool(GetWeather.class)
    .addUserMessage("What's the temperature in New York?");

BetaMessage response = client.beta().messages().create(createParamsBuilder.build());
```

Here `client` is an `AnthropicClient`, for example from `AnthropicOkHttpClient.fromEnv()`. The class's fields define the parameters that the tool accepts.